A question about something from April 2026 lands past the point where Claude Sonnet 5's knowledge is most extensive and reliable, which is January 2026. For each current model, that point comes after April: June 2026 for Claude Haiku 5.5 and Claude Fable 5.2, and October 2026 for Claude Sonnet 5.6 and Claude Opus 5.6. The specification that records this date for each model is the reliable knowledge cutoff.